The only IT generalist at a regional logistics firm gets a mixed bag of questions every week: where an unfamiliar address is located, what time it is at a partner's depot, which browser a driver's tablet reported. He wonders whether one Claude plugin could cover most of these instead of several separate ones.

The IPGeolocation.io MCP Server, the official MCP server from ipgeolocation.io in the Claude marketplace, provides 16 tools across seven areas. Those areas are IP geolocation, IP security, abuse contact lookup, ASN data (an ASN is an autonomous system number, which identifies a network on the internet), timezone lookups and conversions, astronomy data, and user-agent parsing (reading the text by which a browser or app identifies itself). His three questions fall under geolocation, timezones and user-agent parsing, so the one plugin has tools for each.